A podcast-editing agent on Claude Sonnet 5.5 glues its own reminder about episode length onto whatever the producer typed, and it repeats that reminder after each audio-analysis call. The reminder has stopped having much effect.

On Claude Sonnet 5.5 and Claude Haiku 5.5, the user's words and the application's notices should travel separately and never share a block. The producer's words go in a `text` block after the last `tool_result` in the `user` message. The reminder goes in its own mid-conversation system message (`role: "system"`) following that `user` message.

Frequency matters too. Claude Sonnet 5.5 can ignore a developer's instructions and reminders when they show up after every tool result, so the agent should not send one each time. Both placements are append-only, which means the preserved-thinking check, the API's test that the conversation before a replayed `thinking` block is unchanged, isn't affected by the choice.